**I've connected Google to Claude, but when I say "make me a deck" I get a file to download. Why doesn't it land in Google Slides?**

Your request didn't mention Google. When you ask Claude for a document or deck without naming Google, it creates a local file that you can download. To get a Google file, ask for a Google doc, a Google sheet, or a Google Slides deck by name, for example "make a Google Slides deck from these notes." The other route is to paste a link to an existing Google Docs, Sheets, or Slides file into the chat so that Claude works in that file.